**What to have ready before encoding a policy for Claude Code**

One policy, a named person who owns it, and a written source of truth for it: with those in hand, a team can start writing a skill for Claude Code. Nothing else is required first. Teams that have no `CLAUDE.md` yet are not blocked, because a skill works without one. Having that file is still useful, as it stores the agent's working knowledge alongside the code in the repository.